Someone who needs to choose where inference runs for the Claude API should look at data residency in the Claude API Docs, which covers the location options for that product. Inference is the model processing behind each Claude response. The toggle named US-only inference has a different scope: it belongs to a Claude Enterprise organization on a usage-based plan and keeps that organization's processing on United States servers.